`cypress-tap` is a skill in the Cypress plugin for Claude, listed in the claude.com marketplace. It drives a Cypress open-mode session through the `cypress tap` command. In that session it can run and rerun specs, wait for fresh results, and inspect reporter and command logs. It can also query or rewind the app under test, with the DOM as one of the means.